Marisol runs IT for a mid-sized logistics company, and colleagues keep passing around add-ons for Claude that they found on forums. Her workaround was to open each file and read it herself, which didn't scale, and she worried that something labeled "invoice helper" might do more than it claimed.

Skill and plugin scanning is built for this worry. It is a security feature on Claude's Enterprise plans that automatically checks third-party skills and plugins for malicious content at the moment someone uploads or edits them, before they can run in the organization. Skills and plugins can come from outside the company, and one that looks helpful could be designed to quietly misuse whatever access it receives. With scanning enabled, the check happens at upload or edit time without Marisol having to trigger it.